**Q: The customer will reply days later, probably in a different chat, with something like "see answers to 1 through 3." Am I right that customer-inquiry-intake saves the exact questions so it can match those up?**

That is right. The customer-inquiry-intake skill in Anthropic's Claude for Manufacturing plugin keeps the question email word for word, numbered as sent, in the `open_questions` field of the intake form, the structured record it builds from the RFQ. A later chat can then match each answer to its question without guessing. One condition applies to edits: if the estimator says they changed the email before sending it, the skill stores the estimator's version in place of the draft.